**Q: I'm sanity-checking an opex build and want a rough yardstick. What spending levels does Anthropic's dcf-model skill treat as normal for sales, R&D and overhead?**

A: The dcf-model skill, found in the model-builder plugin of the anthropics/financial-services repository, lists typical operating expense ranges as shares of revenue for its discounted cash flow models. Sales & Marketing typically runs 15-40% of revenue, depending on the business model. Research & Development is typically 10-30%, a range the skill gives for technology companies specifically. General & Administrative typically sits at 8-15% of revenue and shows leverage as the company scales, meaning the percentage shrinks as revenue grows. All three are described as typical ranges.